**Private and IPv6 records don't pass under a declared gateway block**

Once an administrator declares an IPv4 block for a Claude apps gateway in `gatewayInternalNetworks`, a private address outside that block no longer satisfies Claude Code, and neither does an IPv6 record. All DNS records for the gateway host must sit within the one block. An extra record, say for a second site, is handled by removing it from what developer machines resolve or by offering an internal-only hostname. Otherwise `/login` stops with `Every address for gateway host <host> must be inside its declared network <block>`.